Building a school's weekly timetable takes a scheduling agent many rounds: propose, find a room clash, retry. The developer wants fewer minutes per timetable and has shortlisted only Claude models smaller than the one in use.

The shortlist should extend upward. A more capable Claude model sometimes finishes a task in fewer turns, so on Claude Platform latency candidates come from above the current model in the lineup as well as below it. Whether that happens for timetables is a question for the eval, measured in seconds per completed task with output tokens per task beside them.

Two conditions apply to the larger candidate. It is a lever that costs money, so what it adds per task counts against the cost limit. It is also a migration: apply that model's breaking changes in a test runner or behind a flag before timing it.